A design you create in Claude Design is private at first, so colleagues need access granted before they can open it. Letting someone view, comment on, or edit the work is done by clicking "Share," where you pick both the people allowed to open the design and the actions available to them. This step requires Claude on web or desktop, because the iOS and Android apps don't let you change sharing settings.